Leads, conversations and data fields each have a pair of tools in one Claude Marketplace plugin built for go-to-market teams. The field pair is `list_crm_fields` and `list_data_model_fields`. Conversations get `list_conversations` and `get_conversations`, while the two lead tools are named `list_leads` and `get_lead`. All six sit in the tool list of the plugin from Spara, which calls itself the platform for agent-led growth.